# How to do the "Think more ambitiously" exercise in Claude

"Think more ambitiously: level up your ideas" is lesson 32 of AI Fluency for Scientists (beta), a Claude Academy course. Lessons in this course take between 2 and 7 minutes, and most are hands-on exercises in Claude. This one is a 2-minute lesson. Its point is that AI can raise the ambition of an idea as well as speed up its execution.

**Step 1. Open your course chat.** The exercise takes place in that conversation with Claude.

**Step 2. Enter the prompt.**

```
Pick one of my experiments from my folder and walk me through how I can think more ambitiously here.

Give me three versions, each ambitious in a different way:
- Altitude: what outcome is this really for, and what would going after that outcome directly look like?
- Depth: what would the most thorough version look like, done as the best person in the world would do it?
- Range: which other fields' methods would change what's possible here?
```

**Step 3. Read the response as if a coworker had written it.** Imagine that someone you work with has just proposed these ideas. Decide what feedback you would give that person, which points you would push back on, and which ones you like.

**Step 4. Give Claude that feedback.** Write it as you would for the colleague, then see what Claude says in return.

The lesson's takeaway concerns what to do when AI makes work faster. Finishing the same project sooner is only one of the available options, and the three versions in the prompt give you others to weigh against it.